Chats and classic projects in claude.ai are the two places where an uploaded file can be checked by an organization's endpoint ahead of storage by Claude. A file added to a chat and a file added to a classic project both fall within that scope, according to Anthropic's announcement of December 4, 2026. The beta feature that covers these uploads is file checks, part of Inference hooks.